The generated `ResourceTest` suites under `test/anthropic/resources/**` are the only tests in anthropic-sdk-ruby that need the mock API server, found on port 4010 or at `TEST_API_BASE_URL`. An `APIConnectionError` in those suites means the mock isn't running. Helper, credentials, middleware and client tests run offline against WebMock. So do two hand-written files that sit inside that same directory: `resources/messages/streaming_test.rb` and `resources/beta/messages/streaming_test.rb`.